**We deploy our Claude Enterprise MCP tunnel through Argo CD. What do I change there when correcting a wrong tunnel domain or ID, and when do I put it back?**

Two settings change at the start. Turn off automated sync before editing anything, because it deploys each edit immediately and the corrected `tunnel.domain` or `tunnel.id` shouldn't go out yet. Also write down the current value of `setup.skip`, then set it to `false`.

Both are restored as the very last step, at the end of the credential cleanup, after token revocation and after deleting any replaced connect token Secret. Return `setup.skip` to the value you recorded and switch automated sync on again. If the tunnel is a research preview one in claude.ai, these steps apply only on release 3.0.0 or later.